What makes an AI agent effective? Four key principles are that the agent integrates and uses tools, executes tasks made of multiple steps, interacts with its environment, and solves problems autonomously. Two Anthropic applications put these ideas on display. One is Claude Code, the agentic coding assistant that runs in a terminal, and the other is Computer Use, the tool collection through which Claude works with a full desktop computer environment.